**Is the syllabus graph Claude draws just a static picture?**

*I assumed it was an image I look at and that's it. Can I dig into a single week?*

The graph is interactive. Clicking a topic in Claude's syllabus dependency graph opens a panel with three things: what comes before that topic, what it unlocks later in the course, and how major textbooks handle the same spot in the sequence. In an Intro to Macroeconomics map, for example, the panel for AD-AS equilibrium lists its prerequisites and shows how Mankiw and Blanchard sequence it. The textbook comparison works as a second opinion on each ordering choice you have made, one topic at a time.